**Q: I want the commands Claude Code runs to be sandboxed, but our build writes to `/tmp/build` and pulls packages from npm. How do I keep those working?**

Turn on the `sandbox` setting and list what the build needs. For a team, this can go in the repository's committed `.claude/settings.json`:

```json
{
  "sandbox": {
    "enabled": true,
    "filesystem": {
      "allowWrite": ["/tmp/build"]
    },
    "network": {
      "allowedDomains": ["registry.npmjs.org", "*.example.com"]
    }
  }
}
```

Setting `enabled` to `true` sandboxes commands. The `filesystem.allowWrite` list makes the build directory writable. The `network.allowedDomains` list pre-allows the npm registry and the example.com domains. These values are illustrative rather than a recommended baseline, so replace the path and domains with the ones your project uses.